Before prototyping a voice ordering kiosk for a bakery chain, a developer blocks out time for an approval process, assuming that quicker Claude API responses always need special permission.

That wait may be unnecessary. Fast mode, selected with `speed: "fast"` on a request, has its own rate limits, and some Claude models come with a default fast mode rate limit. For those models, an organization on a qualifying usage tier doesn't need to request fast mode access. The default doesn't cover every model or every tier, so the developer should confirm that both the chosen model and the organization's tier qualify. The Rate limits page in the Claude Console (`platform.claude.com/spending/rate-limits`) shows the organization's tier and limits.

Two conditions affect the kiosk's design: fast mode is in research preview for Claude Opus 5, and Claude Platform on AWS doesn't offer fast mode.